No single percentage gives the cost of reusing cached prompt tokens across all Claude models. Claude Mythos 5 bills 10% of its base input price, the rate outside two cheaper groups. Half that share, 5%, applies to Claude Sonnet 5.5, Claude Sonnet 5.6, Claude Opus 5.5, and Claude Opus 5.6. The lowest share, 2.5%, covers Claude Mythos 5.1, Claude Fable 5.1, Claude Mythos 5.2, and Claude Fable 5.2. These percentages are the per-model rates for prompt caching reads.